**Returning linter output to a Managed Agents session**

Consider an agent in the Claude Managed Agents beta (`managed-agents-2026-04-01`) that has a custom tool named `run_linter`. When the agent calls it and the call is allowed, running the linter is the client's job. The client then reports what the linter printed through a raw HTTP `POST` to `/v1/sessions/$SESSION_ID/events`. The call's ID goes in `custom_tool_use_id`, the text goes in a `content` block, and the event type is `user.custom_tool_result`.

```json
{
  "events": [
    {
      "type": "user.custom_tool_result",
      "custom_tool_use_id": "sevt_abc123",
      "content": [{ "type": "text", "text": "No linting errors found." }]
    }
  ]
}
```